When a monday CRM holds messy data that needs bulk cleanup, boards whose health needs auditing, or deals that need updating after a meeting, a plugin in the Claude marketplace is listed as covering all three. Its listing says it can "audit board health, clean up messy data in bulk, and turn meeting notes into deal updates." The plugin is called monday CRM.